**My plan is to trigger a deployment on the Claude API and then watch the deployment run object to see when the session finishes. That should work, right?**

It won't. The `BetaManagedAgentsDeploymentRun` object returned by the beta Run Deployment Now endpoint (`POST /v1/deployments/{deployment_id}/run`) has no session lifecycle tracking. What it records is the outcome of session creation: either the session was created or the attempt failed. Progress and completion of the session after that point are outside what this persistent, append-only record of one deployment execution covers. Treat it as the answer to "did the session get created?" and not to "is the session done?" The example response does include a `session_id` field.